**Egress is default-deny where our MCP tunnel stack will run. Which rules do I file, and can I update the IP allowlist myself?**

File two firewall rules for a Claude Enterprise MCP tunnel: allow DNS, and allow outbound connections on TCP 443 to the required hostnames.

The IP allowlist is a separate matter and applies only if your organization has one. In that case, the egress address of the deployment must be on it, or the egress address of the deployment's forward proxy. An Owner (Owner or Primary Owner) adds that entry, so unless you hold one of those roles, give the address to an Owner. Both items are prerequisites, so arrange them before you deploy the stack.